**Q: I'm new to MCP Apps. How does the interface my server provides talk to the host app? Do I have to learn some new UI messaging format?**

Under SEP-1865, the Final-status MCP Apps proposal created on 2025-11-21, there is no separate custom format. The UI iframe and the host exchange messages over the JSON-RPC base protocol that the Model Context Protocol already uses. The authors had two reasons. One is reuse: existing MCP infrastructure, such as type definitions and SDKs, carries over. The other is that JSON-RPC brings advanced capabilities with it, including timeouts and errors. The SEP describes the design as it was accepted, so look to the current specification for authoritative requirements.